**Question:** I only use Claude on my Android phone. Do I need to get on a computer to subscribe to Claude Pro, or can I do it from the app?

**Answer:** You can do it from the phone. Claude for Android lets you sign up for the Claude Pro plan inside the app, and the subscription goes through as an in-app purchase. Open the side menu, tap the gear (or your initials or photo) at the bottom, and look in Settings for the "Want more Claude?" card or the "Claude Pro" card. Either one leads to the payment instructions that finish the purchase.